**Q: I've seen "re-ranking" mentioned in RAG pipelines that use Claude. Where does it fit, and what does it actually do?**

LLM-based re-ranking is a post-processing step at the end of retrieval. In a hybrid setup, you search two indexes, a vector index and a BM25 index, and merge their results into one list. Re-ranking happens after that merge. You send the merged search results to Claude along with the user's question and ask Claude to reorder them by how relevant each one is to that question. It doesn't replace either index or the merge. It adds one more step on top of them, and its output is a reordered list of the most relevant documents. The Claude Academy course "Claude with Amazon Bedrock" teaches this pattern as an addition to hybrid retrieval.